The custom content type is the Claude API citations option for lists, transcripts, special formatting and more granular citations. Its `source` has `type` set to `content` and holds a list of text blocks. No additional chunking is applied, so every block stays one citable unit, and citations report block indices that begin at 0.

```json
{
  "type": "document",
  "source": {
    "type": "content",
    "content": [
      { "type": "text", "text": "Step one: unplug the router." },
      { "type": "text", "text": "Step two: wait, then plug it back in." }
    ]
  },
  "citations": { "enabled": true }
}
```

Here the second step is block 1.